"Improving frontend design through Skills", Anthropic's article of November 12, 2025, compared output from a base prompt with output from the same base prompt plus a typography section. Anthropic said typography alone led to significant improvement. It also noted that the mandate to use more interesting fonts seemed to encourage the model to improve other aspects of the design as well, while adding that fonts are just one dimension.